**Q: Our devices already have a Claude Code `managed-settings.json`. I'm worried it will wipe out the inference provider and models that we set in Claude Desktop on 3P. Will it?**

Those settings belong to the group that Claude Desktop on third-party (3P) treats as "always applied". Claude Desktop passes keys such as your inference provider and models directly to the Claude Code process, and Claude Code's own managed settings, including a `managed-settings.json` file, leave them unaffected. Some always-applied keys have exceptions, so look up the specific keys that you rely on.

The keys at risk are the ones applied as managed policy, such as the sandbox's folder and network limits. By default, Claude Code ignores those when a Code session has its own managed settings.